A food bank's operations lead is about to ask Claude to chart what a funding drop would do. She already knows one answer would be useless to her: a picture in which every category shrinks, since most of her operations spending is a warehouse lease that costs the same whatever happens.

The fix belongs in the prompt. When asking Claude in chat for side-by-side budget scenarios, a user who knows which categories are fixed costs should say so. A short remark such as "ops is mostly rent" is enough, and Claude then holds that line steady across the scenarios it draws. She types her total, her rough percentage split and the funding that might disappear, then adds that remark about rent so that operations stays level in each stacked bar.